**Stopping new versions from arriving on their own**

Priya runs endpoints for an engineering firm with Macs, Windows laptops and Linux workstations, and she wants Claude Desktop to change version only when her team ships it. In a third-party (3P) deployment, she sets `disableAutoUpdates` to `true` in the same place where `releaseChannel`, the key that picks the release channel, would be set. Depending on the setup, that is an MDM (device management) profile that sets only app-behavior keys, the response of a bootstrap server, or the rest of the device's configuration. In the admin console, the equivalent is the **Block auto-updates** switch on the **Telemetry & updates** page.

The Linux workstations need a different step. There, `disableAutoUpdates` doesn't stop updates of the standard package, because new versions arrive through apt. Priya turns off Anthropic's apt repository on those machines.